**Q: Where can Cowork pull context from?**

Three places, by Anthropic's account: your existing tools, your browser, and your documents. Cowork, the mode of Claude that goes beyond chat to take on delegated multi-step work, has tools that let it gather context from each of them. Anthropic's Cowork team walks through those context-gathering tools in the on-demand webinar "Cowork Workshop: Foundations." The same webinar lists connecting your tools as part of handing Cowork its first task, and it covers Claude in Chrome for web apps and dashboards and Claude for M365 for in-document editing.